Ravi manages a product team and has to explain to his sales colleagues how their assistant answers a question about a stored document. His slide shows Claude reaching into the tool server by itself, and an engineer tells him the arrows are wrong.

When an application answers with Model Context Protocol (MCP) tools, it works through its MCP client, the code that communicates with the MCP server. The Claude Academy course "Introduction to Model Context Protocol" gives the order:

1. The application uses the client to get the available tools.
2. It sends those tools to Claude along with the user's question.
3. Claude decides which tool to use, such as `read_doc_contents` in the course project.
4. The application uses the client to execute that tool.
5. The result is returned to Claude, which responds to the user.

Ravi redraws the slide with the application and its client between Claude and the server.